**Do I have to create the issuer, the service account and the rule one by one to let a Google Cloud app call the Claude API with Workload Identity Federation?**

No. A wizard in the Claude Console creates all three. Open the Workload identity page at `platform.claude.com/keys/workload-identity`, click **Connect workload**, and pick the **Google Cloud** tile. It walks you through registering Google as the federation issuer, creating the Anthropic service account, and creating the federation rule that binds your Google service account to it.

If you would rather script the setup, send the same values to the Admin API. You need permission to create these resources in your Anthropic organization. Users of Claude Models on Google Cloud (Anthropic managed) skip this setup and authenticate with Google Cloud credentials.